**Where an admin switches on Linear for Claude**

Oluwaseun administers tools for a logistics startup. He has created a Linear API key from a dedicated seat for Claude, and the dispatch team is waiting to have Claude log tickets from their threads. He doesn't know where the key goes.

It goes into Claude Tag's Linear connector, which an admin adds in these steps:

1. Go to **Organization settings > Claude Tag > Claude's connectors**.
2. Click **Add** and select **Linear**.
3. Fill in the connect form. **Claude's API key** takes the key from Linear, and **Allowed websites** is preset to `api.linear.app`.
4. Click **Connect** to save the connector.

One warning applies before the last step. The first credential added for a service from this tab is on in every workspace and channel as soon as it is saved, so narrower reach has to be considered beforehand.